Multi-week internal builds cut to three hours, and hundreds of marketers working in one tool across a marketing organization, are the headline outcomes reported in a customer Q&A about Claude Cowork. Nine product and marketing leaders contributed, each walking through how their team puts Cowork to work. Their company is HubSpot, a large North American software business whose agentic customer platform helps marketing, sales, and customer service teams drive growth.